Whether a product returns data or sentences decides how its Claude output gets limited. For data, Claude supplies values that the application's code looks up, through structured outputs. For sentences, replies come only from the builder's own content and are checked against it through citations. One request has to use one feature or the other, because the two can't be combined. Together these are the guardrails that limit output in a non-promptable offering, one with limits enforced by the product.